**When adding a member to an RBAC group fails, is the HTTP status all I get? I'd like my code to tell the failures apart.**

You get more than the status. The Claude API's Add RBAC Group Member endpoint (`POST /v1/organizations/rbac_groups/{rbac_group_id}/members`, for Claude Enterprise organizations only) has its own error codes, and each one arrives as the value of `error.details.error_code` in the response body. They are `rbac_group_grants_owner_access`, `rbac_group_owner_access_unconfirmed` and `sandbox_egress_restricted`. The first two share HTTP status 400, so only that field separates them. Your handler also needs a fallback branch, because this endpoint, like any method, can return the API's general HTTP errors too.